A team writing a release-notes generator in Go wants its Claude agent to work with GitHub. They have the address of a hosted tool service, `https://api.githubcopilot.com/mcp/`, but they are unsure where to tell the agent about it.

That address belongs to an MCP server, an external service offering tools. In Claude Managed Agents (under `client.Beta` in the Go SDK), such servers are declared when the agent is created. `anthropic.BetaAgentNewParams` has an `MCPServers` field, a slice of `anthropic.BetaManagedAgentsURLMCPServerParams`, and each element carries a `Name` and a `URL`.

```go
agent, err := client.Beta.Agents.New(ctx, anthropic.BetaAgentNewParams{
    Name:  "Release Notes Writer",
    Model: anthropic.BetaManagedAgentsModelConfigParams{ID: "claude-opus-5-6"},
    MCPServers: []anthropic.BetaManagedAgentsURLMCPServerParams{{
        Name: "github",
        URL:  "https://api.githubcopilot.com/mcp/",
    }},
    Tools: []anthropic.BetaAgentNewParamsToolUnion{{
        OfMCPToolset: &anthropic.BetaManagedAgentsMCPToolsetParams{
            MCPServerName: "github",
        },
    }},
})
if err != nil {
    panic(err)
}
```

The `Tools` entry refers to the server by the same name and exposes its tools. Credentials are supplied separately, through a vault attached to the session.